A support engineer keeps test questions for a Claude-based assistant scattered across sticky notes and chat threads, and wants them in a form that a script can run. The human-grading example in the Claude Cookbook recipe "Building evals" (March 3, 2024) stores an eval as a Python list of dictionaries with two keys. The `question` key holds the input, and `golden_answer` holds what the human grader should look for. A template function puts the instruction and the tagged question into a single user message:

```python
def build_input_prompt(question):
    user_content = f"""Please answer the following question:
<question>{question}</question>"""
    messages = [{"role": "user", "content": user_content}]
    return messages

eval = [
    {
        "question": "Who won the super bowl in 2024 and who did they beat?",
        "golden_answer": "A correct answer states that the Kansas City Chiefs defeated the San Francisco 49ers.",
    },
]
```

Each sticky note becomes one more dictionary in the list.